**Which version number counts at install time**

Suppose a Claude Code marketplace lists this relative-path entry while the plugin's manifest still says `1.0.0`:

```json
{ "name": "my-plugin", "source": "./plugins/my-plugin", "version": "1.1.0" }
```

On installation, `1.0.0` prevails and the catalog's `1.1.0` loses. Running `claude plugin validate` on the marketplace shows both numbers in a Warning, not an Error. For relative-path entries in `marketplace.json`, the deciding value is the one in the plugin's `plugin.json`.